**We build a plugin zip in CI and want to publish it from Python. What's the call, and is there anything to watch for?**

Open the archive in binary mode and pass it to `create`. This uses the Plugins API for Claude Enterprise organizations, with an Enterprise Admin API key that has the `write:plugins` scope:

```python
client = anthropic.Anthropic()

with open("dist/sales-toolkit.zip", "rb") as archive:
    plugin = client.organization.plugins.create(
        files=[archive],
        release_notes="First release",
    )

print(f"id: {plugin.id}")
print(f"served_version_id: {plugin.served_version_id}")
```

`plugin.id` identifies the new plugin, and `plugin.served_version_id` is the version members are served. The pitfall for pipelines is that the SDK can resend a failed upload by itself. One call in your code may therefore amount to more than one upload attempt, so plan your failure handling around that.